Developers working on the Claude API, on Amazon Bedrock or on Claude Platform on AWS can all configure tools for an agent in Claude Managed Agents. On every one of these platforms the availability is beta, and the web fetch and web search tools are missing on Amazon Bedrock. The beta header associated with the feature is `managed-agents-2026-04-01`.